**Can a tool-assisted reply come back in one round trip?**

*My plan was one POST per user question. I've given Claude a weather tool through the Messages API and would like the forecast-based reply from that single call.*

Plan for two. When Claude calls a tool, one answer takes a pair of Messages API requests. The first sends the question and the tool definition, and its response contains the tool call, a `tool_use` block. The second produces the final answer, and your code has to assemble it from the first response: it repeats the original request, then adds the content Claude returned and the result of the tool. In Anthropic's example with `claude-opus-5-6`, a packing question gets a `get_weather` call from request one and the packing advice from request two.